A data analyst named Freya scripts an MCP client that calls a report tool taking several minutes. If the reply gets dropped, she has to run the whole thing again.

The call-now, fetch-later pattern in SEP-1686 (Tasks, created 2025-10-20) targets this problem. The proposal is a historical record of the experimental tasks feature in the `2025-11-25` Model Context Protocol specification. She augments the request by adding the `modelcontextprotocol.io/task` key to its `_meta`:

```json
{
  "modelcontextprotocol.io/task": {
    "taskId": "786512e2-9e0d-44bd-8f29-789f320fe840",
    "keepAlive": 60000
  }
}
```

`taskId` is a required string, a unique identifier that her client generates. `keepAlive` is an optional number, the requested milliseconds to retain results after completion, and the server may override it. A server without task support for that request must process it normally and ignore the metadata. The draft specification moves tasks into the `io.modelcontextprotocol/tasks` extension (SEP-2663).